HTTP Basic auth or the request body: a confidential OAuth client's secret can reach the token endpoint either way, and Claude Managed Agents (beta) lets you say which. The choice is made in `refresh.token_endpoint_auth` of an `mcp_oauth` credential stored in a vault, the credential store that Anthropic manages. When the secret should travel in the body, use this shape:

```json
"token_endpoint_auth": { "type": "client_secret_post", "client_secret": "..." }
```

For delivery through HTTP Basic auth, keep the same `client_secret` field and change `type` to `client_secret_basic`.